Back from a long break, a game developer named Anika tries to use the `ralph-wiggum` plugin in Claude Code and can't find it under the name she remembers. She originally installed it from `claude-code-plugins`, a plugin marketplace that is now deprecated.

The plugin was renamed. `ralph-wiggum` is now `ralph-loop`, and its commands begin with `/ralph-loop:`. Anika first checks whether commands with that prefix are available in her session. If they aren't, she installs the plugin under its new name from Anthropic's official marketplace by running this in her shell:

```
claude plugin install ralph-loop@claude-plugins-official
```

Her other `claude-code-plugins` plugins can stay as they are, apart from the retired `claude-opus-4-5-migration`, which should be uninstalled.